Parcel rates at a small courier come from a TypeScript function that yields an object, and a second function yields a bare total. The developer exposing them to Claude is unsure what shape the results should have.

Tools used with the tool runner, the beta SDK feature that executes tools when Claude calls them, can return a string, and that string becomes one text content block. Structured data, such as a JSON object or a number, must be encoded as a string first. In TypeScript, each tool's `run` function does it like this:

```typescript
run: async (input) => {
  return JSON.stringify({ carrier: "express", days: 2 });
}
```

```typescript
run: async (input) => {
  return String(input.a + input.b);
}
```

The Python SDK follows the same rule, using `json.dumps(...)` for an object and `str(a + b)` for a number.